When marketing data from multiple platforms is needed for analytics and reporting, Anthropic's Marketing plugin can pull it through the Supermetrics MCP server. Competitive traffic analysis and market benchmarking come from Similarweb, and backlink analysis, site audits and SEO keyword research from Ahrefs. Performance reports can draw on product analytics and user behavior data from Amplitude. Campaign data, contact management and marketing automation tracking are covered by HubSpot.